The Design plugin is an optional part of assembling a design spec in Claude Cowork. It supplies /design-handoff and other research and structuring skills as a starting point, but the prompt that asks Claude to assemble a folder's contents into a single spec works without it. If your admin manages plugins and Design isn't available to you yet, skip the plugin step.